A telemetry destination, as read by the `anthropic_telemetry_destination` data source in Anthropic's Terraform provider, is an OpenTelemetry OTLP/HTTP endpoint that belongs to an organization. Each destination covers some of that organization's workspaces. The spans from a workspace go to every destination that is both enabled and covers the workspace, so a workspace covered by two enabled destinations sends its spans to both.